**Q: My Zoom Video SDK web app creates the video element, but all I see is a black box, or sometimes nothing at all. What usually causes that?**

The web troubleshooting guide in the partner-built Zoom plugin (anthropics/knowledge-work-plugins) lists three causes for this symptom:

1. The app isn't listening to the `peer-video-state-change` event.
2. The code uses the deprecated `renderVideo()` where it should use `attachVideo()`.
3. The element that `attachVideo()` returns was never appended to the DOM.

Its fix addresses each one: call `await stream.attachVideo(userId, VideoQuality.Video_360P)`, pass the returned element to `container.appendChild()`, and register a handler with `client.on('peer-video-state-change', ...)` that attaches a participant's video when `payload.action` is `'Start'` and detaches it otherwise.